A newly hired plant manager named Tomasz is preparing for his first one-on-one with a shift supervisor. He doesn't yet know which supervisors answer to which managers, and he would like to see what roles this particular person has held at the company before they sit down.

His company uses BambooHR, and BambooHR can be connected to Claude through its listing in the Claude marketplace. Once that connection is in place, Claude can tell him who reports to whom and can pull an employee's job history. Tomasz can ask who the supervisor reports to, then ask for the supervisor's job history, and walk into the meeting with both answers. Each request runs as the BambooHR user who connected, so what comes back depends on that account's access.